**We have an existing discount. Can we start on Claude Models on Google Cloud (Anthropic managed) today and get the discount sorted out afterward?**

That order is risky, because discounts cannot be applied retroactively to usage. Anthropic advises customers with an existing discount to contact their account executive before getting started with Claude Models on Google Cloud (Anthropic managed), to ensure the discounts are applied correctly. Either the Anthropic account executive or the Google Cloud account executive can be the contact. Anthropic included this warning in its October 22, 2026 announcement that the Anthropic managed offering was generally available.